Four optional inputs and five read-only outputs describe a Claude Tag Slack channel in Terraform. The outputs are two timestamps (`created_at` and `updated_at`), the channel's `settings`, the `sources` those settings come from, and Slack's identifiers in `slack`. The inputs are `id`, `find_one_by`, `include_inherited` and `betas`, and none of them is marked as required. This schema belongs to the `anthropic_beta_claude_tag_slack_channel` data source in Anthropic's Terraform provider, which is in public beta.

```hcl
output "slack_ids" {
  value = data.anthropic_beta_claude_tag_slack_channel.example.slack
}
```